**Sampling values that MCP servers SHOULD avoid**

`"thisServer"` and `"allServers"` may be removed in future Model Context Protocol (MCP) spec releases, so servers SHOULD avoid them in `sampling/createMessage` requests. The proposal SEP-1577 (created 2025-09-30, kept as a historical record of the accepted design) placed both behind the `clientCapabilities.sampling.context` client capability and left only `"none"` outside the soft deprecation. All three are values of one request param, `includeContext`.